**Using 30-day-retention models locally under the BAA**

Members of a HIPAA-ready Enterprise organization may want Anthropic's Covered Models, which need 30-day data retention, in sessions on their own computers and under the Business Associate Agreement (BAA). For Claude Code, zero data retention (ZDR) for Claude Code prevents this, absent express authorization from Anthropic for that organization. What makes it possible in both products is the HIPAA configuration, applied to Claude Code (local mode) and Claude Cowork (local mode).